Forty times the input cost of a normal cached turn: that was the one-time charge in Anthropic's test on a 100,000-token Claude Opus 5.5 conversation, $0.80 USD in place of $0.02 USD. The cause was moving from 5-minute to 1-hour caching partway through, which made the first turn at the new setting write the entire prompt to the cache again. Avoiding that charge means fixing the prompt cache duration when the conversation opens.